Checking design decisions against recent user feedback and support tickets depends on having a user feedback connector connected. Likewise, pulling a design straight from Figma, inspecting its components, tokens and layers, and comparing it with the existing design system for consistency depends on a connected design tool. These conditional instructions to Claude appear under "If Connectors Available" in the design-critique skill of Anthropic's Design plugin, in anthropics/knowledge-work-plugins.